Real-time flight and hotel data can be reached directly through Claude when planning a trip, according to one travel listing in the Claude marketplace. The same listing says users can compare prices instantly, apply flexible filters and receive intelligent recommendations, and that these features bring Claude's capabilities into travel planning. The company behind the search, and the name on the listing, is lastminute.com.